The business system is unreachable on the morning that a shipping lead needs to know whether any out-of-spec valves left the dock. The plant's workbook is available, and he hopes that it can answer the question.

It answers only part of it. When the ERP, either Oracle NetSuite or Infor M3, is unavailable, the `ncr-writeup` skill in Claude for Manufacturing can still take on-hand inventory from the workbook, which is the plant's consolidated dataset. In-transit and at-customer quantities cannot come from there, because the workbook never carries shipments. The skill therefore asks about shipments directly, and it records those two locations as unverified until confirmed. The nonconformance report (NCR) still gets written, with the unconfirmed locations marked for what they are.